**Q: I've been treating the project root as fixed at launch for Claude Code's agents-md mod, so nested AGENTS.md files go stale after `/cd`. True?**

That is mistaken. The mod's hook on the `Read` tool gets the root live from `$.session.root()`, so it follows `/cd`, a host's directory change and worktree moves. A moved root starts over both the sets of nested files already delivered and the fallback decision about whether `AGENTS.md` stands in for `CLAUDE.md`.

Two situations attach nothing. A file outside the root gets nothing, because the engine attaches no nested `CLAUDE.md` there either. Runs where the engine attaches nothing to a turn also get nothing: `--bare` with its `CLAUDE_CODE_SIMPLE`, or `CLAUDE_CODE_DISABLE_ATTACHMENTS`. Both variables are read on every Read through `$.env.get`.